A destroy or replacement that fails on a protected resource in the beta Anthropic Terraform provider is expected behavior. Getting past it takes two steps: one apply that switches protection off, followed by a separate run that destroys or replaces the resource. The setting responsible is `deletion_protection`. It starts enabled on the types that offer it, and some resource types lack it altogether.